**Briefing: questions and answers on the Viberate music data plugin**

*Where is it listed, and what is it for?*
The Claude marketplace on claude.com lists it under the name Viberate music data. The plugin makes music industry data about artists, tracks, festivals and charts available inside Claude.

*What does the listing claim that it delivers?*
By the listing's account, it supplies chart rankings, audience geography, playlist placements, social metrics and real streaming numbers, and it does so for millions of artists and tracks.

*Which tools deal with tracks?*
Four tools have names that begin with `get_track`. They are `get_track_chart`, `get_track_details`, `get_track_metrics` and `get_track_spotify_playlists`.

*Which tools deal with festivals?*
Three names begin with `get_festival`: `get_festival_chart`, `get_festival_details` and `get_festival_lineup`. The lineup tool has no equivalent among the track tools, and the track tools for metrics and Spotify playlists have no equivalent among the festival tools.

*Is there a tool for reference data?*
Yes. It is called `get_reference_data`.

*Does the plugin include anything for subscriptions?*
It includes four such tools, named `buy_subscription`, `cancel_subscription`, `get_subscription_status` and `manage_subscription`. They appear in the same tool list as the music data tools, which makes the subscription group as large as the track group and one tool larger than the festival group.